**Worked example: counting sequence sends per rep in Common Room**

A sales manager asks Claude how many contacts each rep sent to sequences last week. Claude is using the manager-report skill from the partner-built Common Room plugin in anthropics/knowledge-work-plugins, which queries `commonroom_query_analytics`.

The metric named `recordsAddedToSep` counts contacts sent to each destination, successful or not, and its grouping must include `sepDestination`. The skill notes a complication: a workflow often sends the same contact to several destinations, for instance an Outreach sequence together with a Salesforce export.

**Step 1: find the destination names in use.** The skill has Claude do this once:

```
metrics: ["actions"]
groupBy: ["sepDestination"]
filters.repMetrics: ["recordsAddedToSep"]
```

**Step 2: sort the names.** Those shaped like `addTo…Sequence` are sequences. Those shaped like `exportTo…` or `create…Prospect` create CRM records.

**Step 3: count per rep.** The second query uses the settings below, with `sepDestinations` set to the sequence names from step 2:

```
metrics: ["records"]
groupBy: ["rep"]
filters.repMetrics: ["recordsAddedToSep"]
```

`records` returns distinct records, while `actions` returns a count of actions. These are the only two metrics that accept `filters.repMetrics` and `sepDestinations`; any other metric given them fails with "applies only to repAction metrics". Both can also be grouped by team, segment, sepDestination, repMetric, actionType, recordType, month or week.

**Step 4: report.** The skill tells Claude to report sequence sends unless the manager asks for something else, and never to add sequence figures and CRM figures together.